Fifteen to eighteen correct labels out of 20 was the range for every run in a Claude Sonnet 5 triage test by Anthropic, however the tool catalog was supplied. Scoring required an exact match against gold labels, with three runs per configuration on August 19, 2026. The catalog consisted of genuine definitions from public MCP servers, though the agent only ever called its own two tools. Runs that loaded the whole catalog and runs that deferred it with `defer_loading` behind tool search both landed inside that range.